Have the subscription ID ready for your account team when the Verification Portal for Claude Platform verifies an Azure subscription and then answers “This subscription couldn’t be linked”. A single retry, by contrast, suits “Claude usage in this subscription is already linked somewhere else”, with the account team as the next stop when the same text comes back. That retry is off the table for companies whose own customers use Claude through their product, who contact the account team without relinking.